The scope of tres-ledger-link, a skill in the TRES Finance plugin for Claude Code, is limited to a single tab of the TRES Finance ledger: Transactions. Five other tabs are named as outside that scope, namely Accounting, Roll Forward, Pivot Tables, Cost Basis and Trial Balances. When a user requests a link to any of them, the skill's instructions tell Claude to stop and explain that the skill does not cover those tabs.